**Oops, I dismissed the "Choose what Claude does on these repositories" dialog during Code Review setup without clicking Turn on. Do I have to pick all my repos again?**

You don't. Closing that dialog without clicking Turn on leaves the repositories you selected in place, so they remain added to your Claude organization's list. What's left is turning Code Review on. Go to Organization settings > Claude Ship on claude.ai and use the switch under Review again. As with the first attempt, this takes the Owner role or the Claude Ship Admin permission in your Claude organization.